The install name of an additional Claude Enterprise MCP tunnel stack, such as `mcp-tunnel-3`, goes in different places depending on the deployment tool. On Argo CD, use it for the Application and for that Application's namespace. On Docker Compose, use it for the deployment directory, which is the one holding `docker-compose.yaml`, because Compose names a project after its directory.